`ALLOW_ENVIRONMENT_KEY_IN_SANDBOX` is the setting that the `cloudflare-containers/` example requires before it accepts any work. This example, part of the claude-quickstarts self-hosted sandboxes for Claude Managed Agents, still has to pass the environment key into the container. Until the setting is in place, it refuses all work. The README in `cloudflare-containers/` says when that trade is acceptable.